**Minimal working Python for calling Claude from a GKE pod with Workload Identity? The federation rule exists already.**

Pass `WorkloadIdentityCredentials`, imported from `anthropic`, as the client's `credentials`. Its `identity_token_provider` is a function that fetches a Google identity token for the audience `https://api.anthropic.com`. This assumes that the pod's Kubernetes service account is bound to a Google service account.

```python
import os
import anthropic
import google.auth.transport.requests
import google.oauth2.id_token
from anthropic import WorkloadIdentityCredentials


def fetch_google_identity_token() -> str:
    request = google.auth.transport.requests.Request()
    return google.oauth2.id_token.fetch_id_token(request, "https://api.anthropic.com")


client = anthropic.Anthropic(
    credentials=WorkloadIdentityCredentials(
        identity_token_provider=fetch_google_identity_token,
        federation_rule_id=os.environ["ANTHROPIC_FEDERATION_RULE_ID"],
        organization_id=os.environ["ANTHROPIC_ORGANIZATION_ID"],
        service_account_id=os.environ["ANTHROPIC_SERVICE_ACCOUNT_ID"],
        workspace_id=os.environ.get("ANTHROPIC_WORKSPACE_ID"),
    ),
)

message = client.messages.create(
    model="claude-opus-5-6",
    max_tokens=1024,
    messages=[{"role": "user", "content": "Hello from GKE"}],
)
```

The Anthropic Python SDK then handles the Workload Identity Federation exchange and refresh.